A developer at a ticketing startup is about to run a new script that rewrites the company's permitted network ranges for Claude. He wants to know two things first: whether the restriction is currently active, and whether anyone could repair a mistake.

Reading the list with the Admin API's `GET /v1/organizations/ip_allowlist` (beta, header `anthropic-beta: admin-ip-allowlist-2026-10-22`) helps with both through the `enforcement` field. When the IP allowlist is on, `enforcement.type` is `enabled`:

```json
"enforcement": {
  "type": "enabled",
  "admin_access": { "type": "any_address" }
}
```

When it is off, `enforcement` is `{ "type": "disabled" }`.

He should check `admin_access` before the first write to confirm a way back in. With `any_address`, the people who manage the allowlist can open the settings page from any address, if the page is available to the organization. With `listed_addresses_only`, they can open it only from a listed address.